A staging environment has piled up dozens of dummy user records in Anthropic's API after months of demos. The operations engineer responsible wants a Go script that shows them all and then clears out the ones she picks.

These records are user profiles, which the Anthropic Go SDK exposes in beta under `client.Beta.UserProfiles`. To see them, she calls `List` with an `anthropic.BetaUserProfileListParams` value. It sends GET /v1/user_profiles and returns `*pagination.PageCursor[anthropic.BetaUserProfile]`, a page of profiles. To remove one, she calls `Delete` with its ID, which sends DELETE /v1/user_profiles/{user_profile_id}.

```go
// listParams is an anthropic.BetaUserProfileListParams
page, err := client.Beta.UserProfiles.List(ctx, listParams)

// body is an anthropic.BetaUserProfileDeleteParams
removed, err := client.Beta.UserProfiles.Delete(ctx, userProfileID, body)
```

Here `removed` is a `*anthropic.BetaDeletedUserProfile`, a separate type from the `anthropic.BetaUserProfile` items in the listing.